**Passing explicit files to `ant apply`**

`ant apply` syncs Managed Agents resources from files, and the safer way to call this Anthropic CLI command is with the specific files you wrote:

```sh
ant apply agents/summarizer.md environments/cloud.yaml
```

Given `.` or a directory, it applies everything that resembles a resource. Claude Code plugins, conda (`environment.yml`) and Kubernetes (`deployments/`) use the same names, and a cloned repository can contain files its user never read. Reserve directory arguments for cases where the whole tree is wanted.